**Decision guide: can this deployment use Managed Agents memory stores?**

Memory stores give Claude Managed Agents persistent text documents that survive across sessions. Whether you can use them, and how the agent reaches them, depends on platform and environment. Work through these questions.

**Which platform are you on?** The feature is in beta on four: the Claude API, Amazon Bedrock, Claude Platform on AWS, and Claude Models on Google Cloud (Anthropic managed).

**Do your sessions run on self-hosted environments?**
- On Claude Platform on AWS, such sessions can't attach memory stores.
- On Claude Models on Google Cloud (Anthropic managed), memory stores aren't supported for such sessions either.
- Where self-hosted sandboxes do use stores, expect a copy and not a live mount. Your environment worker downloads each attached store into the sandbox before the agent's tools run, then keeps that copy in sync with the store.

**Are you on Amazon Bedrock?** The access model is different. No directory is mounted in the sandbox; the agent works through memory tools that the service runs. Send `managed-agents-2026-04-01` as the beta header on memory store requests, leave out `agent-memory-2026-07-22`, and follow AWS's documentation for setup.

**What about zero data retention (ZDR)?** Managed Agents memory is not eligible for ZDR. The one exception is self-hosted Managed Agents under Legacy ZDR. Sessions are stateful resources, and their transcripts stay in place until you delete them.